The wait tool (`wait_20261101`), which Claude calls to pause for slow results under async tools on the Claude Messages API, goes into `tools` on the conversation's first request. Keep it on every later request that sends `tools`. Adding the entry partway through changes `tools`, and that change invalidates the prompt cache and can affect earlier thinking blocks.

```json
{ "type": "wait_20261101", "name": "wait" }
```